**Beyond the math, what does a finished valuation from the initiating-coverage skill need? I recall three to five catalysts and the same number of risks.**

You recall correctly. The success criteria for Task 3 (Valuation Analysis) of the initiating-coverage skill in anthropics/financial-services say the analysis should identify 3-5 key catalysts and 3-5 key risks. It should also arrive at a defensible price target, provide a clear buy/hold/sell recommendation, and be auditable and transparent. That recommendation is draft analyst work product: the repository's README states that nothing in it is investment advice, that its agents do not make investment recommendations, and that every output is staged for human sign-off.